The `reranker_fn` parameter of `Retriever`, in the Python example code of the Claude Academy course on Claude with Google Cloud's Vertex AI, connects re-ranking to a retriever. It accepts the re-ranker function, which sends search results to Claude for reordering:

```python
retriever = Retriever(bm25_index, vector_index, reranker_fn=reranker_fn)
```

Once the function has been passed in, it is called automatically after the initial hybrid search over the BM25 and vector indexes completes.